Claude's continuous source-code security loop, described on Anthropic's cybersecurity solutions page, joins threat modeling, discovery, verification, triage, and patching into one process on a codebase. Anthropic gives a specific reason for this design: "As offensive capability accelerates, the find-and-fix loop has to close faster." The find-and-fix loop is the cycle of locating a vulnerability and then repairing it, and Anthropic's position is that growing attacker capability requires defenders to complete that cycle sooner.